Before launching his first hosted agent, Andre looks for the place to paste his database connection string. He assumes that an agent that uses his data has to hold the password.

In the Claude Cookbook's MongoDB Atlas fraud-review agent, the agent has no such place, because the work is split in two. The Claude Managed Agents loop runs on Anthropic's side. The data path, meaning the Python `pymongo` code that actually talks to MongoDB Atlas, runs in Andre's own notebook process. As a result, `MONGO_URI` (the connection string) and the embedding key never enter the agent or its sandbox. Andre keeps both in his own process and exposes the data through custom tools whose handlers he runs. This holds for the host-side custom-tool design (Path A); the cookbook's Path B, for self-hosted sandboxes only, instead places `MONGO_URI` in the container as an environment variable.